The leaked-token procedure for Claude Enterprise MCP tunnels (revoke the token, check the certificates and tokens, and, for a connect token, deploy new ones) is the fallback on a research preview tunnel whose page says "Use connect tokens for this tunnel" or shows a **Beta token**. It covers an exposure of something other than the Beta token, a Tunnels API key, a cluster, a host or an Owner's account. One exception exists: when a compromise case applies, follow the procedure for a compromised MCP tunnel instead.